Four paths are open once an inbound demand letter has been triaged in Anthropic's claude-for-legal litigation-legal plugin, and the user picks among them. A standalone demand requires nothing more. A letter tied to an existing matter leads to an update of `related_matters` in the log. A counter-demand starts from a pre-populated `demand-intake`, and a new matter starts from a pre-populated `matter-intake`. These four handoffs form the last of the numbered instructions at the top of the `/demand-received` skill.